If a Claude feature works differently from the last time you tried it, check whether it is still in a pre-release stage. Usage patterns and comments from users lead Anthropic to revise features that have not yet become generally available, so the experience can shift over time. This applies to features marked beta as well as to those marked research preview.